**The Verification Portal shows no Platform Zero Data Retention terms for us. We're on Google Cloud, Google managed. What now?**

Contact your Anthropic account team before continuing; that's the step whenever the portal doesn't show these terms, whichever platform you use. Your setup has a possible specific cause. On Claude Models on Google Cloud (Google managed), you might first need to link a project for **Customer use**. Ask the account team which project to link, and review the guidance called "Keep ZDR off a Google Cloud project" as well. ZDR stands for zero data retention, which you can offer only to eligible end customers on the models that the eligibility check covers.